**Which field holds the words in a streamed Claude reply?**

*Terminal app, TypeScript SDK. Need the exact event and property for answer text. And `console.log` or something else?*

Read `event.delta.text`, after two checks: `event.type` must be `"content_block_delta"` and `event.delta.type` must be `"text_delta"`.

```typescript
const stream = client.messages.stream({
  model: "claude-opus-5-6",
  max_tokens: 64000,
  messages: [{ role: "user", content: "Describe a lighthouse at dusk" }],
});

for await (const event of stream) {
  if (
    event.type === "content_block_delta" &&
    event.delta.type === "text_delta"
  ) {
    process.stdout.write(event.delta.text);
  }
}
```

The Claude API sends the answer incrementally, so every such event holds the next piece of it. Use `process.stdout.write`, which prints the pieces back to back as they are generated, whereas `console.log` would end each one with a newline. Keep the second check, since other delta types such as `thinking_delta` use the same `content_block_delta` event.